Up to 30 minutes may pass between editing a rule and seeing its effect on Claude's Google Cloud requests, so a refusal right after the edit may only reflect the wait. The test is to have Claude repeat the same request that was refused earlier. For a Google Cloud identity connection in Claude Tag, this delay belongs to any change made to a VPC Service Controls perimeter.